Not every organization that reads the Activity Feed starts by creating a key. Some skip Compliance Access Keys and Admin API keys altogether and sign in with the credentials of the platform they run on, sending requests to that platform's base URL. The same base URL and credentials serve calls to the Safety Cases API. This is how Compliance API requests work for Claude Platform on AWS organizations.